An agent on Claude Sonnet 5 that both browses and runs shell commands pays for two definitions: about 6,670 input tokens for `browser_toolset_20260801` and 325 for the bash tool. Each companion tool keeps a token cost of its own. Next to browser use, that covers computer use, bash, text editor and custom tools. Next to computer use, it covers the bash and text editor tools.